A QA team at an e-commerce company deliberately pushed its returns-handling agent into odd behavior during a test. That session is now flagged as high risk on self-hosted Claude Managed Agents, and the team doesn't want it treated as a real incident.

**Dismiss session** in risk detection handles this, and only the `admin` role can use it. The flag disappears for everyone in the workspace, not just for the person who clicked. A dismissed session is left out of emails and doesn't count toward automatic pause, the option that lets risk detection pause an agent.

Two limits are worth knowing first. A dismissal can't be undone, so the administrator should confirm that this is the test session. Also, a later review may flag the same session again, in which case the flag returns.